**Q: For a follow-up question in Claude Managed Agents, I have to resend the whole chat history and upload the CSV again, right?**

Not if you continue the same session. Its conversation history and container filesystem persist across turns, so a follow-up is another `user.message` event sent to the existing session ID, followed by streaming events again. Both calls are in the beta namespace of the Anthropic Python SDK:

```python
client.beta.sessions.events.send(
    session_id,
    events=[{"type": "user.message", "content": [{"type": "text", "text": text}]}],
)
for ev in client.beta.sessions.events.stream(session_id):
    if ev.type in ("session.status_idle", "session.status_terminated"):
        break
```

`text` holds only the new message. Your code needs to keep the `session_id` from the first turn; the Claude Cookbook's Slack data analyst bot stores it in a dictionary keyed by Slack thread timestamp.